**Q: Which Claude models can I count on to reject a stale thinking block?**

A `thinking` block goes stale when the system prompt, tools or messages before it have changed, and the Claude API's preserved-thinking check detects that. Whether the failure reliably returns a 400 depends on the model:

- **Claude Fable 5.2, Claude Mythos 5.2 and the 5.6 models:** enforced for every account, with no record-only mode.
- **Claude Mythos 5.1:** enforced by default.
- **Claude Fable 5.1, Claude Opus 5.5, Claude Sonnet 5.5 and Claude Haiku 5.5:** with the request field `prefix_mismatch_behavior` unset, a failing request might or might not get the 400.

For the last group, a request that sets `prefix_mismatch_behavior` opts in to enforcement.